**Handover memo: the Claude Managed Agents service you are inheriting (Python)**

Our service starts Managed Agents sessions through the `beta` namespace of the `anthropic` Python SDK. Four things will save you time in your first week.

*Definitions live in the repository.* The agent and the environment are described in version-controlled files, and `ant apply` syncs them. That is the recommended arrangement: the `ant` CLI creates and updates resources, which is called the control plane, while our Python code only runs sessions, which is the data plane. Creating agents or environments from SDK code is reserved for cases where provisioning has to be programmatic.

*The agent ID is stored configuration.* Agents persist, so one agent is created once and then referenced by ID in every `sessions.create` call. If you ever add an `agents.create` call, put it in setup and save the ID that comes back. It does not belong in code that runs per request.

```python
import anthropic

client = anthropic.Anthropic()

def start_session(agent_id, environment_id):
    session = client.beta.sessions.create(
        agent=agent_id,
        environment_id=environment_id,
        async_tools={"type": "enabled"},
    )
    return session.id
```

*No key goes in the code on your laptop.* The bare `anthropic.Anthropic()` constructor picks up `ANTHROPIC_API_KEY`, `ANTHROPIC_AUTH_TOKEN` or a profile from `ant auth login`, and that is the preferred form for local development. Passing `api_key="your-api-key"` is only for a situation where one specific key must be injected.

*Traces have a predictable address.* Insert the session's ID into `https://platform.claude.com/workspaces/default/agents/sessions/{session.id}`. The `default` segment is right only when the API key is in the Default workspace; for any other workspace, put that workspace's ID there.